The Linkly connector for Claude provides four tools for custom domains: `create_domain`, `delete_domain`, `list_domains` and `update_domain_favicon`. Managing custom domains is one of the capabilities that Linkly, a link-management and analytics platform, offers through the connector, and it happens within the user's authenticated Linkly workspace, alongside creating branded short links and reading click analytics.